The draft checklist from an intern at an esports league begins, "Step one: kill the old secret." The match-recap generator still depends on that secret, a legacy workspace key for the Claude API, so recaps would stop until a successor arrived.

Retirement belongs at the end. Replacing a workspace key with a personal or service account key follows this order:

1. **Decide the type.** A tool that only one developer runs takes a personal key. A shared or unattended workload takes a service account key.
2. **Create the key**, scoped to the old key's workspace unless more workspaces are needed. An organization admin creates a service account key.
3. **Deploy it** wherever the generator reads the old key, adding the `anthropic-workspace-id` header if it is scoped to the organization.
4. **Retire the old key** in the Claude Console: disable it, confirm that requests succeed, then delete it.